**I wrapped my Claude support agent in FastAPI. Am I stuck returning the whole reply at once now?**

No. An HTTP service wrapping a Claude support chatbot could return the Assistant response in its entirety, but it can also use Server-Sent Events, abbreviated SSE. SSE allows responses to be streamed in real time from the server to the client. For a chat built on a large language model (LLM) such as Claude, this provides a smooth, interactive experience. In your setup, the FastAPI service is the server and the customer's web interface is the client. Set up that front end to handle incoming chunks of text and display each one as it arrives, so the customer sees the answer appear progressively.